# Handover note for the next owner of our Claude Tag automation

You are inheriting the scripts that configure Claude Tag, which is Claude working as a teammate in Slack: a person mentions Claude in a channel and Claude replies in the thread. The scripts call the Claude Tag API. That API is in beta, and we can use it because we are a Claude Enterprise organization, the only kind that has access. Each request needs the `experimental-claude-tag-2026-10-21` beta header, which the SDK and the `ant` CLI add for you.

Three properties of the API deserve planning before you change anything.

**The key survives me.** The scripts authenticate with an Enterprise Admin API key read from `ANTHROPIC_API_KEY`. Its owner is the organization, not the person who created it, so calls keep succeeding after that person has gone. Nothing breaks on my last day, and nothing shuts off either. For that reason, never commit the key to a repository and never pass it to anyone else.

**You are not the only editor.** Colleagues can change the same settings in claude.ai or in Slack. Whichever change arrives last is the one that holds, whether it came from a script or from a person.

**Removal is final.** Taking a channel out of Claude Tag deletes that channel's sessions and its memory, and there is no undo. Read any pull request that adds a removal call twice, and confirm the list of target channels with the people who use them.

If you need a new key, ask the primary owner. Reading settings takes the `read:claude_tag` scope, and making changes also takes `write:claude_tag`.